Having decided that a container is too much overhead, a developer still needs a definition for a tool that hands Claude Fable 5.1 a cropped, enlarged region of an image so the model can inspect details more deeply. A working definition already exists. It is in the crop tool recipe, available at https://platform.claude.com/cookbook/multimodal-crop-tool.